**Q: What topics does the Vertex AI course on Claude Academy actually go through? I want the outline before I commit.**

"Claude with Google Cloud's Vertex AI" on Claude Academy is organized into eight topic modules, in this order:

1. Accessing Claude with the API
2. Prompt evaluation
3. Prompt engineering techniques
4. Tool use with Claude
5. Retrieval Augmented Generation
6. Features of Claude
7. Model Context Protocol
8. Agents and workflows

The sequence begins with setup and basic requests, turns to testing and writing prompts, and then reaches larger building blocks such as tools, retrieval and agents. A final assessment follows the eighth module.